**Removing guests to restore Claude Tag replies**

Removing the guests is one fix when Claude refuses to respond in a Slack channel that includes guest accounts. The guests can be found under Channel details -> Members, filtered by "guests". Moving the conversation to a channel with no guests works as well. Either approach leaves Claude Tag's settings untouched, so no other channel is affected. If the fix worked, a mention of Claude in the channel gets a reply.